The Chat SDK × Claude Managed Agents quickstart sends an acknowledgment first and the research brief later, on one long-lived response. When the acknowledgment arrives and a network error follows in place of the brief, something between the browser and the server has likely reaped that response. Two fixes exist: hit the server directly, or raise the proxy's idle timeout. The research itself is not lost, because the turn finished server-side. Reopening the chat from the sidebar shows it.